**Q: To save a box, I was going to install the self-hosted Agent Proxy on one of our Claude Code runner machines. Any problem with that?**

That layout doesn't meet the requirement. The self-hosted Agent Proxy (public beta) needs a machine or a Kubernetes pod of its own in your network, separate from every runner.

It helps to count the pieces. A self-hosted environment for Claude Code has three parts: the environment, the runners, and the sessions. The proxy is a fourth part added to those, sitting between the sessions and the services they call. Plan for a dedicated machine, or a dedicated pod if you run Kubernetes, and keep runners off it.